# How Claude for Government limits the length of a session

Claude for Government gives tenant administrators and organization owners two settings that end a member's session. Both sit under **Sessions and access** on the **Config** page of the admin portal, and both apply to all products.

**Session idle timeout** measures inactivity. It is the time a member can go without activity before being signed out, and it accepts values from 15 to 40,320 minutes (28 days). The default is 720 minutes, or 12 hours. The default used to be 24 hours, and tenants that were using that earlier default kept it as a saved value of 1,440 minutes. Below the tenant, the setting moves in one direction: an organization or group can only shorten the tenant's value, or shorten the default when the tenant has none.

**Maximum session length** measures total time. It caps how long a member stays signed in even while active, after which the member has to sign in again. The range is 60 to 525,600 minutes (365 days), and by default there is no maximum. Each level can set a maximum or shorten one, but it cannot lengthen the maximum past what the level above allows.

The clock for **Maximum session length** always starts at the member's original sign-in, not at the moment an administrator saves the value. A session that is already older than a new maximum therefore ends when it picks up the change, and the member is prompted to sign in again. What that sign-in looks like is up to the agency's identity provider, which either asks the member to authenticate again or passes them straight through.